**How can I poke my Zoom Team Chat bot's webhook from the terminal without going through Zoom?**

Send it a POST request with curl. The Team Chat webhook guide in the Zoom plugin (part of anthropics/knowledge-work-plugins) gives this manual test, where `YOUR_DEV_HOST` is the machine running your webhook server on port 4000:

```bash
WEBHOOK_BASE_URL="http://YOUR_DEV_HOST:4000"

curl -X POST "$WEBHOOK_BASE_URL/webhook" \
  -H "Content-Type: application/json" \
  -d '{"event":"test"}'
```

The request posts a small JSON body with the event name `test` to the `/webhook` path. Keep in mind that the guide expects this call to fail signature verification, so the response you should get back is "Invalid webhook signature". That rejection is the correct outcome.